The Admin and User roles in a claude.ai organization come with limits on network secrets, the API keys stored on Claude Code cloud environments, on Team and Enterprise plans. On your own environment, the **Add secret** button opens a shorter form. On a shared environment, you ask an Owner to add the secret. Owners add and delete those secrets in admin settings (claude.ai/admin-settings): they open the environment for editing from the **Cloud environments** page and select its **Network secrets** row.